**Q: I thought Vuetify MCP only covered regular Vuetify 3 and 4, with nothing for the headless stuff. True?**

That's mistaken. Vuetify MCP also covers Vuetify0, the headless composable and component surface, through five dedicated tools:

```
get_vuetify0_component_guide
get_vuetify0_component_list
get_vuetify0_composable_guide
get_vuetify0_composable_list
get_vuetify0_exports_list
```

Components and composables each have a list tool and a guide tool, and a fifth tool is for the exports list. The Claude marketplace listing for this official hosted Model Context Protocol server suggests using it to pull a v0 selection or form primitive before inventing one.